**Q: My Claude Agent SDK containers shut down when idle and restart when the user returns. Transcripts already get written to disk, so `SessionStore` is just a nice extra, right?**

No, it's required. What you describe is the hybrid session pattern, and it depends on a `SessionStore`, the adapter that mirrors transcripts to durable storage. By default, transcripts live on the container's local filesystem, under `~/.claude/projects/` or the `projects/` directory under `CLAUDE_CONFIG_DIR` if that is set. Shut the container down with no `SessionStore` configured and the transcript is lost with it.

While you're configuring this, look at your hosting provider's idle timeout too. Tune it to how frequently you expect users to come back.